**Q: We're moving from in-process sessions to one sandbox per session via `--on-work`. Our poller command already has idle and concurrency flags. Can they stay where they are?**

Move them. In self-hosted Claude Managed Agents (beta), `ant beta:worker poll` ignores both `--max-idle` (how long to wait on an idle session) and `--max-concurrent-calls` (how many of a session's tool calls run at once) whenever it has an `--on-work` script. Pass the two flags to the `ant beta:worker run` command that your script starts.

```bash
# poller
ant beta:worker poll --on-work ./start-sandbox.sh

# command that start-sandbox.sh starts for each session
ant beta:worker run --max-idle 300s --max-concurrent-calls 2
```

The defaults for these flags are `60s` and `1`.